Adalat AI co-founder and CEO Utkarsh Saxena made a conditional prediction about the nonprofit's WhatsApp chatbot, which uses the Claude API to give Indian litigants information about their court cases. "If the chatbot proves itself in India, the model is replicable across the Global South," he said. Saxena also said: "The Anthropic partnership could scale with us into common-law jurisdictions serving over two billion people."